**Trimming spend on a budget-bound computer use agent**

When cost weighs especially heavily on a computer use workload, smaller images are an option. On Claude Sonnet 5, two resolutions offer strong performance at lower cost: 1366×768 and 720p. Which settings fit best is something to establish by testing on your own use case. Resolution is not the only dial, because trying different effort levels, the setting that balances Claude's intelligence against token spend, can help adjust behavior as well.